**I keep seeing "Graph Maker" mentioned among Claude plugins. What is it, and who makes it?**

Graph Maker is a plugin made by Pagespool and listed in the Claude marketplace on claude.com. Its job is to take numbers you already have and turn them into a graph. Pagespool's listing opens with the words "Turn your numbers into a graph" and goes on to describe line graphs over time, bars that compare amounts and stacked bars. You can find it at https://claude.com/marketplace/plugins/graph-maker, where the page offers an "Add to Claude" link.